**We already send messages to Claude from Rust, and now I've been asked to call the Admin API as well. What changes in our setup?**

Two things need attention in the beta Anthropic Rust SDK. The first is a Cargo feature: Admin API support requires `admin`, which you enable by running this in addition to your normal install:

```bash
cargo add anthropic --features admin
```

The second is headers. When an API key isn't scoped to one workspace, a common setup builds the client with `anthropic-workspace-id` as a default header through `ClientBuilder::from_env().default_header(...)`. The Admin API refuses that header. If your existing client was built that way, don't use it for admin calls; use a client that doesn't carry the header.